An integrator reviewing the overnight report job asks why its first night looks so different from every night after.

The `morning-plant-pulse` skill in Claude for Manufacturing gives Claude two publishing paths. When the site's dashboard already exists, the order is: `read` it, `query` the `pulse_days` collection where day records are stored, `set` the new day record, compute the trend from the stored records in code, then publish to the same `url`.

The first run has no dashboard to read. It back-fills records for earlier days the exports cover, then publishes with the fixed title and this setting:

```
capabilities: {db: {}}
```

Next it uses `batch` to write the records against the new URL, saves that URL on the `## Dashboards` line of the Open work page, and finally calls `open` so the dashboard is what the person sees.